Gating, or human-in-the-loop approval, is the control need that the Claude SDK tool runner (beta) is not the recommended fit for: use the manual agentic loop, where your code decides when each tool executes. Teams that stay on the runner anyway should put the gate inside the tool's run function. When approval is refused, the function returns a "user declined" result instead of executing. That technique works in every SDK that has the runner.